**Troubleshooting: finding an early topic in "Building with the Claude API"**

These entries are for learners who cannot locate a subject in the Claude Academy course "Building with the Claude API".

**"I looked for system prompts under prompt engineering and did not find the lesson."**
The lesson on system prompts belongs to the opening module, "Accessing Claude with the API". It sits after the lesson on multi-turn conversations and before the one on temperature.

**"I can't find API keys, streaming or structured data."**
All three are in that same first module. It starts with accessing the API, getting an API key and making a request, and its last two lessons before the quiz are response streaming and structured data.

**"I want to test my prompts but don't see where test data or grading is taught."**
Open "Prompt evaluation", the second module. Its lessons describe a typical eval workflow (eval is short for evaluation), the generation of test datasets, and running the eval. Grading has two separate lessons, with model-based grading first and code-based grading second.

**"I'm not sure my topic is in the course at all."**
Check it against the course's scope. Beyond API access and prompt evaluation, the course has modules on prompt engineering techniques, tool use, RAG (Retrieval Augmented Generation) and agentic search, and features of Claude. The remaining teaching modules cover the Model Context Protocol, Anthropic apps, and agents and workflows.